A security patch can leave an attacker with abilities they should not have in two ways: the change may open a path of its own, or the exploit from the finding being patched may remain reachable by some other route. In the Claude Security plugin for Claude Code, both cases are folded into what the patch review brief calls "The one question", which asks what an attacker can do, with the change in place, that they should not be able to. That brief is the file `patch-review-brief.md`.